**Q: Can admins control what users pull down from an SSH box or WSL during a Claude Desktop Code session?**

They can in third-party (3P) deployments, where Claude Desktop uses the organization's own model provider. The setting is `remoteFileDownloads`, added as a beta in v5.11492.0 on 2026-11-12. It controls which files users can download from an SSH host or from WSL in Code sessions. Left unset, it lets users download documents, images and small text files.

Read the setting's help before you put it in an MDM (mobile device management) profile. Setting it there carries a risk: devices can lose settings or WSL sessions.